When a user asks for a competitive landscape, the Market Researcher plugin in the Claude marketplace has a component intended for that request. It supplies a framework for building a deck that runs across market positioning, deep-dives on competitors, comparative analysis and strategic synthesis. The name of this deck-building component is competitive-analysis.